Adding a file, listing files and removing a file each map to one call in the Anthropic Python SDK. Adding is a POST to `/v1/files` answered with `FileMetadata`, and the method is named `client.files.upload`. Listing is a GET on the same path that yields a `SyncPageCursor[FileMetadata]`, through `client.files.list`. Removing is a DELETE on `/v1/files/{file_id}` that yields a `DeletedFile`, through `client.files.delete`.

```python
client.files.upload(**params)  # POST /v1/files
client.files.list(**params)    # GET /v1/files
client.files.delete(file_id)   # DELETE /v1/files/{file_id}
```